Giving a Claude Enterprise group one shared monthly amount is done in Organization settings, because the Admin API doesn't offer it yet. The tab is Usage > Spend limits > By group/tier. If the group already has a spend limit, open its menu and choose "Edit limit." If it has none, the tab's add button lets you enter the amount as you add the group. The value to set is the Monthly pooled budget, and you can optionally add a Member monthly limit.